A biostatistician must review and validate the sample size calculations before the study starts, because they are preliminary, and updated assumptions or regulatory feedback may change the final number. That warning appears as a disclaimer next to two supporting items: NCT numbers and citations for the similar trials that informed the assumptions, and the name of the calculation software (nQuery, PASS, R and SAS PROC POWER are the examples given). Claude is instructed to include all of this in Section 9.2 by the clinical-trial-protocol skill from Anthropic's anthropics/life-sciences repository.